**No setup tab after switching Claude Code builds**

If you change to a different Claude Code build or config directory and no browser tab appears asking you to connect the Claude in Chrome extension, that is expected behavior. Such a switch can cause a session to rewrite the configuration file used for Chrome integration, but a rewrite doesn't trigger the prompt. Only the initial installation of this file, the native messaging host configuration file, makes Claude Code open the connection tab.